**`memory_20250818`: declaring the memory tool**

`memory_20250818` is the type identifier of the Claude API memory tool, which lets an agent write notes to persistent storage outside the context window. Its declaration contains two fields, `type` and `name`. It has no `description` and no `input_schema`. In Python the whole spec is one line:

```python
MEMORY_TOOL_SPEC = {"type": "memory_20250818", "name": "memory"}
```

No beta header is needed for it. The storage backend is implemented by the client, which handles the commands `view`, `create`, `str_replace`, `insert`, `delete` and `rename`.